Kenji, a technical writer who builds a plugin for his docs team, wants Claude Code to judge whether a tool call makes sense in context. He cannot see how to express that judgment as a fixed rule.

The plugin-dev hook-development skill describes two hook types, command hooks and prompt-based hooks, and it recommends the prompt-based type. A prompt-based hook uses LLM-driven decision making for context-aware validation, so Kenji writes his criteria as a sentence:

```json
{
  "type": "prompt",
  "prompt": "Evaluate if this tool use is appropriate: $TOOL_INPUT",
  "timeout": 30
}
```

The skill lists four supported events for this type: Stop, SubagentStop, UserPromptSubmit and PreToolUse. Kenji wants the check to happen before a tool runs, so he attaches the hook to PreToolUse.